**One compartment ID for the whole organization**

Filling in the compartment condition of an AWS KMS key policy for a customer-managed encryption key (CMEK) usually means copying a compartment ID for each workspace from the Claude Console. In one case there is just one ID for the organization, and it comes from claude.ai: Claude Enterprise. Its ID is shown with the key under **Encryption keys** on the Data and privacy page, https://claude.ai/admin-settings/data-privacy-controls, which is part of **Organization settings**.